Claude Tag stays quiet in a Slack channel whose workspaces are paired to different Claude organizations, and it responds when every workspace sharing the channel is paired to one and the same organization. A third case arises when one of the workspaces isn't paired to a Claude organization at all: an answer is then possible when the app has been installed for the whole Slack organization. These rules apply to channels shared across Enterprise Grid workspaces, called grid-shared channels.